**Raw JSON for subscribing to tool list changes in MCP?**

For Model Context Protocol (MCP) version 2026-07-28, send a JSON-RPC 2.0 request with the method `subscriptions/listen`:

```json
{
  "jsonrpc": "2.0",
  "id": 4,
  "method": "subscriptions/listen",
  "params": {
    "_meta": {
      "io.modelcontextprotocol/protocolVersion": "2026-07-28",
      "io.modelcontextprotocol/clientInfo": {
        "name": "example-client",
        "version": "1.0.0"
      },
      "io.modelcontextprotocol/clientCapabilities": {
        "elicitation": {}
      }
    },
    "notifications": {
      "toolsListChanged": true
    }
  }
}
```

The `_meta` object holds the standard per-request fields: protocol version, client identity and client capabilities. Next to it, `notifications` is the filter, and `"toolsListChanged": true` asks for changes to the server's tool list. Keep track of the `id`, because that value (`4` here) becomes the subscription ID on every notification in the stream. Only servers that declared `"listChanged": true` in their tools capability offer this notification.